Extra verification time is the cost of scanning for vulnerabilities without a sandbox, since no proof of concept (PoC) can be run when there is no live target. Teams may accept that cost when cloud dependencies, data stores or similar complexities make a representative environment impractical. They begin with discovery from source code analysis, which several teams and Anthropic itself have found effective with frontier models, and invest in the sandbox later, once the volume of findings justifies it. This option appears in Anthropic's Claude Opus guide "Using LLMs to secure source code," dated May 27, 2026.